**`--json` on `claude plugin marketplace add`**

With `--json`, Claude Code's `claude plugin marketplace add` command prints one JSON object on the last line of stdout. The object says whether the command succeeded and carries its message. The flag requires Claude Code v2.1.287 or later. It has no effect when combined with `--claudeai`, the flag that adds a marketplace hosted on claude.ai by name.

```bash
claude plugin marketplace add your-org/your-marketplace --json
```